A hotel group pays for Claude Enterprise and encourages front-desk and sales staff to take Anthropic's courses on using Claude. Regional trainers track progress by asking people to email screenshots, and a developer wants the group's training portal to fill itself in.

Those courses live on Claude Academy (academy.claude.com), Anthropic's course site. Each member's record in one course is called an enrollment, so a receptionist who takes two courses has two enrollments. The Admin API lists the organization's enrollments, which lets the portal show who took which course and who completed it. In the Python SDK the call is `client.organization.academy.enrollments.list(...)`.

The developer needs an Enterprise Admin API key with the `read:academy` scope. The endpoint serves only Claude Enterprise organizations, and it excludes those with HIPAA readiness enabled.